**`/feedback` in Claude Code has failed several times today. Is there somewhere else to report the bug, and can I paste my whole session in there?**

File it at github.com/anthropics/claude-code/issues, but don't paste the session. Issues in that repository are public, so leave out code, transcripts, and anything else confidential.

GitHub is the fallback when `Couldn't send feedback` keeps appearing in one of these forms:

- followed by `(request timed out)`
- followed by `(couldn't reach the service)`
- followed by `(server returned <status>)`
- with no reason given

For the timeout and unreachable-service cases, try sending again first, since the dialog retains what you typed.